Persisting embeddings means caching them to disk so that they need not be recomputed in every session. The Claude Cookbook recipe "Tool search with embeddings" (November 24, 2025) recommends it as a next step for an embedding-based tool search, the setup in which embeddings match Claude's natural language queries to relevant tools. The benefit is a shorter startup time, since a new session can reuse the stored embeddings.